**Q: When I move a refused Claude batch request to a different model, I figure I swap the `model` string, strip the thinking blocks out of the history, and leave the rest. Correct?**

You have those two parts reversed. Thinking blocks, the model's reasoning content from earlier turns, can stay in the conversation history when you retry, so stripping them isn't necessary. The request's settings are what need attention: they must fit the second model. For each Message Batch request that ended with the stop reason `refusal`, review the settings in `params` against the model you are retrying on, such as `claude-opus-4-8`, and change any that don't suit it before you resubmit.